**The accumulation contract for streamed tool input**

The accumulation contract is the three-step procedure for assembling a tool call's input from Claude Messages API streaming events. It is the same for standard and fine-grained tool streaming.

1. On `content_block_start` with `type: "tool_use"`, initialize an empty string.
2. For each `content_block_delta` with `type: "input_json_delta"`, append the fragment.
3. On `content_block_stop`, parse the accumulated string.

In Python notation, the first two steps are:

```python
input_json = ""                          # step 1
input_json += event.delta.partial_json   # step 2, once per delta
```